**Q: I'm in a remote Claude Code session and tried to publish an artifact. The error says I need a claude.ai login and that this session authenticates through the machine that launched it. Where am I supposed to sign in?**

Sign in on the launching machine. Claude Code refuses an artifact publish or read when the session has no claude.ai login usable for artifacts, and this version of the `Artifacts need a claude.ai login` error tells you that your remote session's authentication comes through the machine that started it.

There are two steps. Sign in to claude.ai on the machine that launched the session, and then reconnect the remote session.